A graduate student on Claude's Free plan hears a lab mate describe how Claude picks up ready-made instructions and scripts for recurring chores. He assumes that this is reserved for paying customers and goes on retyping his formatting rules by hand.

His plan already qualifies. Skills, the directories of instructions, scripts, and resources that Claude loads for specific tasks, are available in the Claude apps on the Free, Pro, Max, Ultra, Team, and Enterprise plans. What can block him is a setting: skills run in Claude's code sandbox, so **Code execution and file creation** has to be on. On Free, Pro, Max, and Ultra plans he turns it on himself under **Settings > Capabilities**. On Team and Enterprise plans, an Owner has to turn on the required settings for the whole organization.